How many tokens has a Claude Console organization used, and what did they cost? A program holding a Console Admin API key has two APIs that report on this. One carries a legacy label: the Usage and Cost API, covering usage and cost. The other, whose name adds the word "Analytics", is the Usage and Cost Analytics API, which reports token usage and cost.